The `footerLinksRegexes` setting in Claude Code, read from user or managed settings, builds a footer badge's link by filling a `url` template with regex captures. Two of the limits on that link concern length and scheme. A constructed URL longer than 2048 characters is dropped. The scheme has to be `https`, `http`, or one of the recognized editor and workspace deep-link schemes: `vscode`, `vscode-insiders`, `cursor`, `windsurf`, `zed`, `jetbrains`, `idea`, `slack`, `linear`, `notion`, and `figma`.